Filing a patent suit can end an entity's patent licenses for material in Anthropic's k12-teacher-skills project, effective on the filing date. The trigger is litigation alleging that a Contribution, or the Anthropic product (the Work) it went into, amounts to direct or contributory patent infringement, and a cross-claim or counterclaim counts as well. What terminates are the patent licenses that entity received under the agreement for that Contribution or Work. The rule closes section 3 of the project's Individual Contributor License Agreement, version 2.2.